**Auto-installing selected plugins without a pin**

You can have Claude Desktop on 3P install only certain plugins from a `url` marketplace, without fixing its version through a `manifestSha256` pin, by setting preferences for those plugins in the `marketplace.json` catalog. Where the file is hosted determines whether this works. Claude Desktop disregards the catalog's per-plugin preferences unless the marketplace comes from the origin of your inference gateway or bootstrap server. The feature is called per-plugin auto-install from a trusted origin.